**Porting the EFS storage policies by hand. What goes in the partition slot, and do the dollar-brace variables stay?**

Set the partition to `aws`, and replace the variables. The CloudFormation template for Enterprise Frontier Safeguards (EFS, in beta) customer-owned storage on Amazon S3 contains `${…}` placeholders. When you rebuild its resources with your own tooling instead of deploying it as a stack, put your own values in place of each placeholder. Everything else should be copied as the template has it, because **Test setup** in the Claude Console checks parts of your setup against the template. You get the template from the **Create in AWS** step of the **Connect storage** dialog by selecting **CloudFormation**.